The platform group at an online education company wants a pipeline that creates a workspace for each new course team. Their existing automated identity deploys within a single workspace, but it can't create organization-level things.

On the Claude API, the Anthropic Terraform provider can manage organization resources through a Workload Identity Federation profile, within federation's permission limits. A federation rule decides which workloads may act as a service account and with what scope. Two conditions must both hold:

- The profile's federation rule grants the `org:admin` scope.
- That rule targets a service account whose `organization_role` is `admin`. The default role, `developer`, isn't enough.

The `org:admin` rule is created in the Claude Console. The group sets it up there against an admin-role service account, then names that rule and account in the federation profile that the pipeline selects with `ANTHROPIC_PROFILE`.